Months after withdrawing Anthropic's permissions from a Google Cloud project, a team wants to refresh that project in Anthropic's Verification Portal and can't. The project never stopped being linked, so the link isn't the problem. What the team lacks is verification access, the access originally granted in the cloud during setup, and it has to be granted again before a refresh can happen. The same order applies to an AWS account: restore verification access, then refresh the linked account.